Claude Desktop conversations and projects remain on the devices a person used even after their account in a Claude government organization has been deactivated. An owner who wants them gone has a second task, covered under Removing data in the Claude Desktop documentation. Selecting **Deactivate** on the **Users** page of the organization admin portal ends the account's access but leaves those conversations and projects where they are.